**One-page briefing for an engineering manager: Managed Agents dreams**

**What the team is proposing to use.** Dreams are the memory-curation feature of Claude Managed Agents. Claude looks back over an agent's past sessions together with its memory store (the notes the agent wrote while working) and delivers a cleaned-up, reorganized store that also includes insights surfaced from those sessions.

**Maturity and access.** The feature is a research preview, offered on the Claude API. Someone on the team must request access at https://claude.com/form/claude-managed-agents. Two beta header values apply: `managed-agents-2026-04-01` and `dreaming-2026-04-21`.

**Model choice.** Each dream names a model in its `model` parameter, and that model runs the dreaming pipeline. The supported set is limited:

| Family | Supported model IDs |
| --- | --- |
| Opus | claude-opus-5-6, claude-opus-5-5, claude-opus-5, claude-opus-4-8, claude-opus-4-7 |
| Sonnet | claude-sonnet-5-6, claude-sonnet-5-5, claude-sonnet-5, claude-sonnet-4-6 |
| Fable | claude-fable-5-2, claude-fable-5-1, claude-fable-5 |
| Haiku | claude-haiku-5-5 |

**Data retention.** Dreams are not eligible for zero data retention (ZDR). The single exception is self-hosted Managed Agents under Legacy ZDR. Sessions are stateful resources, which means their transcripts persist until a developer deletes them.

**The alternative.** If the built-in job offers too little control, the team can construct its own dream, selecting the prompts and the models itself. In that design the team sets the timing, chooses the transcripts to read and determines what happens to them. A recipe in the Claude Cookbook, "Dreaming with a dynamic workflow", shows how to build it.